For background compaction, a Claude API beta (`compact-2026-09-04`) in which a summary is produced while the conversation goes on, the request format is nothing new. The application sends the same compaction request as in the regular compaction loop and receives the same kind of compaction block. The existing rules for continuing from the summary, and for handling a missing summary or an error, carry over unchanged. What makes the request run in the background is the application itself, which launches it through its language's own concurrency tool.